Letting everyone ask data questions through a governed semantic model and its context is the stated aim of one AI analytics platform in the Claude Marketplace. That platform is Omni Analytics, which appears under agents and products and carries the label "Powered by Claude." By Omni's own description, a governed semantic layer is the base on which the platform is built.